**Which key to use for tag reports in a multi-organization setup**

A company with three child organizations wants Usage and Cost Analytics API spend split by project tag for all of them. It needs each child organization's own Analytics API key for those requests. Attempting the same thing from the top level fails: whether the request groups or filters by project tag, a parent organization's key produces a `400` response. Reporting by project tag is a beta capability, with the header `analytics-usage-cost-2026-08-24`.